**For one specific member of a workspace, which ID goes first when I look them up, change them or take them out? Asking about the Anthropic TypeScript SDK.**

The user ID goes first. All three single-member methods on `client.organization.workspaces.members` take `userID` followed by a params object, and all act on /v1/organizations/workspaces/{workspace_id}/members/{user_id}.

```ts
// GET -> WorkspaceMember
client.organization.workspaces.members.retrieve(userID, { ...params });

// POST -> WorkspaceMember
client.organization.workspaces.members.update(userID, { ...params });

// DELETE -> MemberRemoveResponse
client.organization.workspaces.members.remove(userID, { ...params });
```

Looking a member up with `retrieve` is a GET and changing one with `update` is a POST, and both return a `WorkspaceMember`. Taking a member out with `remove` is a DELETE that returns a `MemberRemoveResponse`. By contrast, `list` and `add` on the same resource take the workspace ID first.